A server that sends default values in an MCP elicitation request (an on-demand request for user information) cannot count on every client displaying them. Pre-populating the form is a SHOULD for clients that support defaults, while a client lacking support MAY disregard the `default` field altogether. These client rules were laid down in the Model Context Protocol proposal SEP-1034, created on 2025-07-22 and now Final. It does not reflect protocol changes made after it was finalized.